For two weeks, Dev's agent has been writing bug tickets to files instead of creating them, because his issue tracker wasn't connected. Now he has the credential and worries he'll have to rework how the agent formats tickets.

Dev's setup is the outbox mock from Anthropic's launch-your-agent skill, a Claude Code skill for Claude Managed Agents, in which the agent writes each would-be action as a JSON payload to `/mnt/session/outputs/outbox/`. The skill describes the swap to the real connector in v1 as four changes:

1. Add the MCP server to `mcp_servers`.
2. Add a vault credential.
3. Add an `always_ask` gate.
4. Remove the outbox instruction from the system prompt.

No reformatting is needed. The outbox files were written in the same shape the real call takes, so, per the skill, the payloads the agent already produces map 1:1 onto the real tool's arguments.